**I figured the controls my mod draws are private to my mod. Can another installed mod see or interfere with what users type into my field?**

Yes, it can. Before Claude Code runs a control's callback, it fires `ui.press`, `ui.input`, or `ui.select` with the control's key in `e.element`. Another mod's hook can also run for that event. Such a hook sees what the user typed into your `Input`, and it can change that text or keep your callback from running. The value your callback receives may therefore differ from what was typed, and the callback may not run at all.

There is a limit on the other side: the mods API gives that other mod no method to press your buttons.